"Order helper v2", "order helper v3", "order helper final": a bakery chain's developer makes a fresh copy of the agent each time the wording of its instructions changes, so that the earlier setups stay around. The list is now long, and copies cannot be deleted.

Claude Managed Agents (beta) makes the copies unnecessary, because one agent has versions. The developer changes the existing agent and reads its versions with these SDK methods:

| Task | Python / TypeScript | Go |
| --- | --- | --- |
| Change the agent | `client.beta.agents.update` | `client.Beta.Agents.Update` |
| Read its versions | `client.beta.agents.versions.list` | `client.Beta.Agents.Versions.List` |

A new session can pin one version by passing `agent` as `{type: "agent", id, version}`, while a bare ID string uses the latest. The other agent methods are `create`, `retrieve`, `list` and `archive`. Surplus copies can only be archived, which is permanent.